Invoking `/claude-api managed-agents-onboard` in Claude Code starts an interview that ends with a scaffolded agent for Claude Managed Agents (beta), Anthropic's hosted surface for server-managed stateful agents.

```text
/claude-api managed-agents-onboard
```

Along the way, this subcommand of the `claude-api` skill explains the mental model of Agent configs versus Sessions. It also templates an agent config, configures environments and tools, and sets up the session loop. The final output is runnable code for your language.